# Design note: attributing messages to subagents in a transcript viewer

**Goal.** The viewer shows a past session and marks which messages came from subagents. It's built on the TypeScript Agent SDK (`@anthropic-ai/claude-agent-sdk`).

**Data source.** `getSessionMessages(sessionId, options?)` reads user and assistant messages from a past session's transcript and resolves to `SessionMessage[]`. The required `sessionId` is a session UUID, which the viewer obtains from `listSessions()`.

**Fields in use.** A `SessionMessage` has six properties. `type` is the role, one of `"user"`, `"assistant"` or `"system"`. `uuid` uniquely identifies the message and works as the row key, while `session_id` names the session that the message belongs to. `message` holds the raw payload from the transcript and is typed `unknown`. The last two properties describe parentage:

- `parent_tool_use_id` is set on subagent messages to the `tool_use_id` of the `Agent` or `Skill` tool call that started the subagent.
- `parent_agent_id` is set on messages from a nested subagent to the `agentId` of the subagent that spawned it. It requires Claude Code v2.1.202 or later.

**Classification.**

```typescript
import { getSessionMessages } from "@anthropic-ai/claude-agent-sdk";

async function printOrigins(sessionId: string) {
  for (const msg of await getSessionMessages(sessionId)) {
    const origin = msg.parent_agent_id
      ? "nested subagent"
      : msg.parent_tool_use_id
        ? "subagent"
        : "unattributed";
    console.log(`${msg.uuid}: ${origin}`);
  }
}
```

**Limits.** The last label is "unattributed" on purpose. `parent_tool_use_id` is `null` for main-session messages and also for older sessions, so a `null` doesn't prove that a message came from the main session. Likewise, `parent_agent_id` is `null` for main-session messages, top-level subagent messages and older sessions.